**Worked example: accounting for the 25 operations of the Zoom Video Management API**

The Zoom plugin, a partner-built Claude plugin in Anthropic's knowledge-work-plugins repository, reports that the Zoom Video Management API has 25 endpoint operations, 11 path templates and 5 tags. A tag is a group of operations, and one path template can carry several operations, one per HTTP method. The tag counts can be built up from the paths.

**files: 1.** The tag has a single operation, POST `/video_management/files`, which uploads a file for video management. Its operation ID is `uploadVODtFile`.

**Permissions: 4.** One path, `/video_management/channels/{channelId}/permissions`, supplies all four: `listChannelPermissions` (GET), `createChannelPermissions` (POST), `updateChannelPermissions` (PATCH) and `DeleteChannelPermissions` (DELETE). The running total is 5.

**Channels: 6.** Three operations sit on `/video_management/channels/{channelId}`, namely `getChannelDetail` (GET), `UpdateVideoChannel` (PATCH) and `DeleteChannel` (DELETE). A fourth is `channelActions`, a PATCH on `/video_management/channels/{channelId}/actions`. Listing and creating channels add two more, bringing the total to 11.

**Playlists: 7.** The path `/video_management/playlists` carries `ListPlaylists` (GET) and `createPlaylist` (POST). The path `/video_management/playlists/{playlistId}` carries `UpdatePlaylist` (PATCH) and `DeletePlaylist` (DELETE). Three operations on a channel's playlists complete the seven, and the total reaches 18.

**Videos: 7.** Three operations on a channel's videos, three on a playlist's videos and one that lists all videos raise the total to 25.

The paths tally in the same order: 1 for files, 1 for Permissions, 3 for Channels, 3 for Playlists and 3 for Videos, which makes 11.